**The "stopped after reaching its background time limit" notice in Claude Code**

This notice appears when Claude Code ends a background command that used up its allowed time:

```
Background command "<description>" was stopped after reaching its background time limit
```

The limit exists for background Bash and PowerShell commands in unattended sessions, such as `-p` runs, Agent SDK applications, CI jobs, and cloud sessions. After the stop, Claude is able to launch the command a second time and pass a longer `timeout`.